If following a Claude Code ultrareview hint ended in `fatal: --unshallow on a complete repository does not make sense`, the clone already had its full history, so git rejected the command. Versions of Claude Code earlier than v2.1.221 could lead you there. Whenever the base branch passed to `/code-review ultra` had been fetched from origin and shared no commit with your branch, those versions recommended `git fetch --unshallow origin` in the hint of the `Could not find merge-base` error.